The file `skills/rest-api/references/users.md` is the Zoom Users API reference inside the Zoom plugin, a Claude plugin for planning, building and debugging Zoom integrations that sits in the `partner-built` folder of Anthropic's knowledge-work-plugins GitHub repository. It is an endpoint inventory, a list of methods and paths, and it mirrors the official Zoom API Hub OpenAPI document for the Users product area. That document is at https://developers.zoom.us/api-hub/users/methods/endpoints.json. The base URL that the file gives for the API is:

```
https://api.zoom.us/v2
```